When a distributed system has to create many Zoom meetings, the Zoom plugin in Anthropic's knowledge-work-plugins repository places four components behind one service: an Idempotency Store, a Token Broker, the Zoom REST API and an Outbox/Queue. The service that uses them is the Command Service, which is fed by an API Gateway. Together they form the command path, which sits beside webhook ingress and recovery as one of three parts of the plugin's High-Volume Meeting Platform design.